Templates for a self-assessment, a manager review and calibration prep give a performance review its structure, and Claude Cowork users can get all three from one skill. That skill is /performance-review, one of the people-ops skills included with the Human Resources plugin. Access comes with adding the plugin, which in some organizations is managed by an admin who may not have enabled it so far.